**Three gates in front of async tools**

Whether a Claude Messages API request may use async tools depends on the organization, the model and the way the request is processed. Three elements mark a request as using the feature: the wait tool in `tools`, a running result (a `tool_result` block with `status: "running"`, which leaves its call open), and a late result (any result for a call after its first one). The feature needs no beta header of its own.

*The organization.* Async tools aren't available to an organization with HIPAA readiness enabled. A request with any of the three elements returns a 400 error.

*The model.* Support begins with Claude Opus 4.8 and covers newer models:

- Opus: `claude-opus-5-6`, `claude-opus-5-5`, `claude-opus-5`, `claude-opus-4-8`
- Sonnet: `claude-sonnet-5-6`, `claude-sonnet-5-5`, `claude-sonnet-5`
- Haiku: `claude-haiku-5-5`
- Fable: `claude-fable-5-2`, `claude-fable-5-1`, `claude-fable-5`
- Mythos: `claude-mythos-5-2`, `claude-mythos-5-1`, `claude-mythos-5`

An older model rejects the same three elements, also with a 400 error. The status code alone therefore doesn't tell the first two gates apart, and a developer who sees it should check both. On the Claude API, code can settle the model question before sending anything by reading `capabilities.async_tools.supported` for the model from the Models API. That check is the one to use for a model newer than this list.

*The combination of features.* Batch processing and compaction on demand rule async tools out entirely. A second group has limits when used with them: the `thread` field, server tools, the MCP connector, programmatic tool calling and server-side fallback. A design that relies on one of these should account for its limits before the tool loop is written.